**What the HIPAA Implementation Guide adds to the eligibility tables**

The HIPAA Implementation Guide, available at trust.anthropic.com/resources, shows which features are covered for protected health information (PHI). Check it together with the Claude API feature eligibility tables before PHI goes through any feature. The tables alone aren't enough, since eligibility for zero data retention (ZDR) and coverage under a Business Associate Agreement (BAA) are different things. The web fetch tool illustrates the difference: its ZDR rating is "Yes", its HIPAA rating is "No", and the guide marks it as not covered.